**I remember the Zoom Video SDK's raw data pipe delegate on Windows being small, just one callback for frames and one for on/off status. Do I have that right?**

Yes. `IZoomVideoSDKRawDataPipeDelegate` declares exactly two callbacks in the Windows API reference of the partner-built Zoom plugin (anthropics/knowledge-work-plugins). `onRawDataFrameReceived` takes a pointer to `YUVRawDataI420`, the SDK's raw video frame interface. `onRawDataStatusChanged` takes a `RawDataStatus`, an enum whose only values are `RawData_On` and `RawData_Off`.

```cpp
class IZoomVideoSDKRawDataPipeDelegate {
public:
    virtual void onRawDataFrameReceived(YUVRawDataI420* data) = 0;
    virtual void onRawDataStatusChanged(RawDataStatus status) = 0;
};

enum RawDataStatus {
    RawData_On,
    RawData_Off
};
```

Both methods are pure virtual and return `void`, so a concrete delegate class implements both.